**Q: I'm new to managing Claude Tag in Slack with Terraform. How can I tell where a workspace's environment or guest policy setting is coming from?**

Read the `sources` attribute of the `anthropic_beta_claude_tag_slack_workspace` resource in the Anthropic Terraform provider, which is in public beta. Its read-only `sources.environment_id` block reports the settings level that `environment_id` (the environment Claude's sessions run in) comes from. The `sources.guest_policy` block does the same for `guest_policy`, which controls what Claude does in a channel while a Slack guest is in it. Both blocks have the same six nested attributes, all read-only:

```
default
slack_channel
slack_default
slack_grid_channel
slack_parent_channel
slack_workspace
```

You don't configure any of these. The values themselves belong in the resource's `settings` attribute.